# Self-test: operating EFS customer-owned storage on Google Cloud

These exercises cover Enterprise Frontier Safeguards (EFS, beta) with a Cloud Storage bucket in your own account.

**1. A teammate deleted one of the bucket's custom roles and plans to apply the setup file again. Will that fix it?**
No. An apply doesn't restore a deleted custom role. Run `gcloud iam roles undelete` within 7 days. Reapplying with the same values suits changed grants or settings, after you check that the plan destroys nothing. A disabled key version needs `gcloud kms keys versions enable`, preceded by `restore` if destruction is scheduled. Other causes go to your Anthropic account team.

**2. Writes have failed since yesterday. Is the data held in Anthropic-managed storage?**
No. Anthropic retries failed writes, stops by about 72 hours after the request, and then deletes the data, which nobody can recover. Restore the bucket within about 46 hours of the request and keep each workspace on it.

**3. Read one bucket's status with the Python SDK.**

```python
import anthropic

client = anthropic.Anthropic()
storage = client.beta.organization.external_storage.retrieve(
    "estrg_01SDCCSbTxrXDpWc1phhtcfK"
)
print(storage.status.type)
```

The ID names the External Storage, Anthropic's record of your bucket.

**4. How does `GET /v1/organizations/external_storage` page its results?**
It returns buckets newest first, 20 per page or up to 1,000 with `?limit=`. Pass the response's `next_page` as `?page=` to continue.

**5. What access does someone need to review and answer Safety Cases?**
In the organization's folder, they need to list and read `transcripts/`, `review-cases/`, `review-summaries/`, `review-notices/`, and `review-responses/`, and to create files under `review-responses/`. You grant this in Google Cloud IAM, limited to those folders, because the setup file doesn't.